TheySaid's plugin for Claude includes seven tools for setting up and running usability tests. Three have names that end in `usability_test`: `propose_usability_test`, `launch_usability_test` and `relaunch_usability_test`. Two refer to design snapshots: `prepare_design_snapshot` and `check_design_snapshot`. The remaining pair, `get_test_status` and `get_test_results`, are named for a test's status and its results. All seven appear in the plugin's Claude marketplace listing.